**Q: Finance wants a one-time file of Claude spend by person and by model. Do I need to write API code for that?**

No, a CSV export covers it. As a Claude Enterprise admin, open the Analytics page and stay on the Overview tab. Find the spend section, titled "How much is Claude costing?", and click "Export spend report." The file breaks spend down per user and per model.

You choose the period when you export: month to date (MTD), last month, the last 90 days, or a custom range. A custom range can reach at most 90 days back, so check that the period finance wants falls inside that limit.